**An unmatched `mcp_server_url` does not cancel the connection**

`mcp_server_url` is the field that Claude Managed Agents checks to decide which vault credential goes to which MCP (Model Context Protocol) server. If no credential's `mcp_server_url` matches a server's URL, the platform does not skip that server. It still tries to connect, and it does so unauthenticated, with no token injected. A different path, subdomain or non-default port is enough to produce this outcome.